**My agent has to work on a repo, read a few files and reach an MCP server that needs credentials. How does a Claude Managed Agents session get all that?**

Through two mechanisms on the session. Repos and files are resources, a category that also includes memory stores, and resources are attached to the session at startup.

MCP credentials take another route. The session carries vault IDs, which are references to the MCP credentials. Keep this apart from the MCP servers themselves: the servers are part of the Agent's definition, next to its model, system prompt, tools and skills, whereas the vault IDs belong to the session. For your case, define the MCP server on the agent, then give the session the repo and files as resources and the credentials as vault IDs.